Whether a Model Context Protocol (MCP) client treats a cached result as fresh or stale depends on one number from the server, under protocol version 2026-07-28. Given 3600000, the client SHOULD regard the result as fresh for 3,600,000 milliseconds after the response arrives; any positive figure works the same way. Given 0, the response SHOULD count as stale right away, and the client MAY fetch it anew on every use. The number is the `ttlMs` field of cacheable results like `ReadResourceResult` and `ListResourceTemplatesResult`.